Mechanics at a mining company use a staff-only tool that condenses maintenance logs. The company's Claude API organization has a legacy zero data retention (Legacy ZDR) arrangement, and the developer assumes that arrangement carries over to any newer model.

For Covered Models, which otherwise require 30-day retention, it takes more:

* **Claude Fable 5, 5.1, 5.2 and Claude Mythos 5, 5.1, 5.2** are unavailable under Legacy ZDR unless Anthropic expressly authorizes them.
* **Claude Opus 5.6** depends on eligibility, which not every Legacy ZDR organization has. An organization with an Anthropic account team asks that team to confirm.

Since the tool is for internal use and the organization already has Legacy ZDR, the company can also apply for a data retention exemption for supported Covered Models. The application covers the Claude API, Claude Platform on AWS, and Claude Models on Google Cloud (Anthropic managed).